**Why every reviewer runs the author's steps**

If you write an NDA review process in Claude and hand it to other reviewers, the steps they run are the ones you wrote. A colleague turns the skill on, types `/nda-first-review`, and your process is what runs. The reason is that shared skills are view-only. This applies on Team and Enterprise plans where the organization has not switched skill sharing off.